Chapter 07 of Anthropic's code modernization playbook, titled "Getting started with code modernization," includes an example modernization maturity model. The model has four levels, which run in ascending order from Ad hoc to Planned, then Systematic, and finally Optimized. According to the playbook, organizations typically progress through these levels, and each one builds on the previous. The chapter presents the model as an example that helps an organization assess its current state.